The MCP connector in the Claude API Java SDK is a beta feature, called through `client.beta().messages()`. It takes two builder calls on the same request: one adds the MCP server, and the other adds a `BetaMcpToolset` that refers to the server by name.

```java
.addMcpServer(...)
.addTool(BetaMcpToolset.builder().mcpServerName(...).build())
```

Each `...` marks an argument that the application supplies.